**Code review: a hand-rolled Python poller for Claude Managed Agents events**

The change under review fetches a session's paginated event list with async httpx. Here `http` is an `httpx.AsyncClient` already configured with the base URL and credentials.

```python
async def fetch_events(http, session_id):
    # never waits more than 120 seconds
    return await http.get(
        f"/v1/sessions/{session_id}/events",
        timeout=httpx.Timeout(120),
    )
```

**Comment 1: the code comment is wrong.** `httpx.Timeout(120)` limits the wait between chunks, and every arriving byte resets it. The same holds for `timeout=(5, 60)` in `requests`. Neither library offers a built-in cap on total elapsed time, so a response that trickles in because of a bad proxy, a stuck chunked-encoding body, or heartbeats can hold this call forever.

**Comment 2: add a real deadline.** Wrap the request so that it is cancelled on wall-clock time:

```python
async def fetch_events(http, session_id):
    return await asyncio.wait_for(
        http.get(f"/v1/sessions/{session_id}/events"),
        timeout=120,
    )
```

The calling loop should track `time.monotonic()` and break or cancel when a single request exceeds its allotted time. A watchdog thread is another way to enforce that limit.

**Comment 3: do not hide stalls.** If this endpoint sends headers and then nothing finishes, the likely causes are an accidental call to `GET /v1/sessions/{id}/events/stream` or a stall on the server. Report it instead of adjusting client settings.

**Comment 4: consider removing this function.** The Python SDK's `client.beta.sessions.events.list()` covers polling and `client.beta.sessions.events.stream()` covers streaming. They are the preferred route because sensible timeout and retry handling is already built into them.